Knitters on a pattern-sharing site request a sweater resized to their measurements, and the developer wants each result as a file they can print. What must be true for an agent's file to reach the site's server?

Claude Managed Agents (beta) needs two things. The agent must have the `write` tool, or alternatively `bash`, enabled; without either it cannot create output files. And the files must be saved in `/mnt/session/outputs/`, because that is the directory whose contents the Files API captures. The server then finds them with a `files.list` call scoped to the session and fetches them with `files.download`. The prompt should therefore name a path such as `/mnt/session/outputs/sweater-medium.md`.

This holds for Anthropic's cloud containers. In a self-hosted sandbox (`config: {type: "self_hosted"}`), that directory does not exist and the worker uploads no deliverables.